**Q: The Level 3 eval in the Claude RAG notebook finished and my output scrolled away. Did it write the results anywhere?**

Yes. In the July 2024 Claude Cookbook guide "Retrieval augmented generation", the evaluation of Level 3, the pipeline that combines summary indexing with re-ranking by Claude, saves its results to three files:

- `evaluation_results_level_three.json`
- `evaluation_results_detailed_level_three.csv`
- `evaluation_results_level_three.png`

The CSV holds the detailed results, and its name has `detailed` before `level_three`. At the end of the run, the notebook also prints average precision, recall, F1, Mean Reciprocal Rank and end-to-end accuracy, followed by an "Evaluation complete" line that lists all three file names.